Workload Identity Federation can issue an access token, and a C# service holding one needs to put it in the right place before calling the Claude API. Developer API keys and access tokens go to separate properties in the Anthropic C# SDK, and the SDK's credential precedence decides the winner when several sources are present. A Developer API key belongs in `ApiKey`; an access token belongs in `AuthToken`.

```csharp
using Anthropic;

AnthropicClient client = new() { AuthToken = "my-access-token" };
```